**Q: I calculate tokens per second for Claude API responses by dividing the visible answer tokens by total request time. A colleague says that's wrong. Is it?**

Your colleague has a point, on both halves of the fraction. Output speed, given in output tokens per second (OTPS), describes how fast the response arrives between the first token and the last. The time window opens at the first token, so the initial wait after sending the request isn't part of it. That earlier wait is a separate measure, time to first token.

The token count also includes thinking. If the model thinks before it answers, those thinking tokens belong in the figure along with the text. Count all output tokens, thinking included, and divide by the time from first token to last.